Availability of Managed Agents permission policies is identical on three platforms: the Claude API, Claude Platform on AWS and Claude Models on Google Cloud (Anthropic managed). On each, the status is beta and all models are covered. Permission policies are the Claude Managed Agents settings, `auto`, `always_ask` and `always_allow`, that control when an enabled tool runs.